At a veterinary clinic chain, staff keep asking for new integrations to be switched on for Claude. Priyanka, the operations manager, wants a Monday morning view of what has been asked for, with the freshest asks on top.

The beta Claude API tracks these asks as Connector Requests. A Connector Request concerns one directory connector that members have asked for, and it is addressed by `directory_connector_id`.

```
GET /v1/organizations/connector_requests
GET /v1/organizations/connector_requests/{directory_connector_id}
```

List Connector Requests, the first call, returns the organization's Connector Requests with the most recently requested first, which is the order Priyanka wants. When one entry needs a closer look, Get Connector Request retrieves the organization's Connector Request for that single directory connector. She places the directory connector's ID in the path to select it.